**Q: Our billing graph shows one big uncached request right when we define our first tool in a system message. Every tool in `tools` is deferred. Related?**

Yes, that is the expected cost. On the Claude Messages API, a `tools` array in which every tool has `defer_loading: true` is normally rejected with a 400 error. It is accepted only when two things hold together: the request sends the `inline-tools-2026-09-15` beta header, and `messages` contains a `tool_addition` block. Your request met both, so it went through, but in that setup the first tool defined by value (a `tool_definition` inside the block) causes one full prompt cache miss.

To avoid the miss in new conversations, keep at least one non-deferred tool in `tools` from the first request. A tool search tool counts as non-deferred.